Holding Claude to a strict list of tools on GitHub requires `--permission-mode acceptEdits`. Under the default, auto mode, a user's allow rules are not an absolute boundary, because the safety review can pass a tool call that those rules do not cover, and the call then runs. This caveat accompanies the "What Claude Cannot Do" list in the documentation of Claude Code Action (anthropics/claude-code-action), which says the action supplies no tools for the listed operations.